The redesign of Anthropic's test selection service followed Claude's advice and gave the service an in-memory data store, as Sachin Malhotra reported in September 2026. Any listener worker, which records test results, can process any result and append it to a journal in the store. Workers hold nothing in memory, so they are stateless and horizontally scalable. A small separate consumer process rolls the journal up into per-test history every few seconds, and the selector, which chooses tests for pull requests, can look that history up quickly.